Keeping Claude's file tools from reading beyond a Code session's working directories in Claude Desktop on 3P takes one boolean. With it on, file tools in any mode turn down most reads outside the session folder and the `allowedWorkspaceFolders` list. The protection has gaps: shell commands are restricted only in part, a user's own Claude Code settings can open folders again (home included), Git configuration remains readable although it may contain credentials, and Claude Code managed settings usually take precedence without `parentSettingsBehavior: merge`. The key, supported from version 1.46388.1, is `blockReadsOutsideWorkingDirectories`.